**Q: Our OIDC metadata is public, but it lives at a different address than the issuer URL in our tokens. Does that rule out the default key lookup for Claude federation?**

It doesn't. The default `discovery` mode of Workload Identity Federation (WIF) has an optional `discovery_base` field for a discovery URL that differs from `issuer_url`:

```json
{ "type": "discovery", "discovery_base": "https://..." }
```

Anthropic fetches `<discovery_base or issuer_url>/.well-known/openid-configuration`, reads `jwks_uri` from that document, and downloads the JWKS (the issuer's public signing keys) from that address. The mode fits any identity provider that serves a standard OIDC discovery document on the public internet. Most managed providers support it, including EKS, GKE, Cloud Run, GitHub Actions and Entra ID.